When a task demands the absolute highest capability from Claude Sonnet 5 and token spending is unconstrained, the matching setting is `max`. The hardest coding and agentic tasks point to `xhigh`. Complex reasoning, coding and agentic work that values quality over speed or cost needs no change at all, because the Claude API and Claude Code both run Claude Sonnet 5 at the suitable level, `high`, by default. Each is a value of the effort parameter, which governs token use and appears as `output_config.effort` in the Messages API.